**Importing `anthropic_beta_tunnel_certificate`**

`anthropic_beta_tunnel_certificate`, the Anthropic Terraform provider's resource for a CA certificate attached to a tunnel, supports import. The `terraform import` command takes the resource address followed by an ID made of two parts joined by a slash, in the form `<tunnel_id>/<certificate_id>`, with the tunnel's ID first and the certificate's ID second.

```shell
terraform import anthropic_beta_tunnel_certificate.example_beta_tunnel_certificate '<tunnel_id>/<certificate_id>'
```